Handicap scoring for a sailing regatta runs through a Python service that tells Claude Opus 4.6 how many tokens to spend reasoning. The club's developer wants to retire that hand-picked number before next season.

The number belongs to extended thinking, which is deprecated on Claude Opus 4.6. Claude 4.7 and later models reject it with a 400 error. Its replacement is adaptive thinking, and the move has three steps: remove `budget_tokens`, set the `thinking` type to `"adaptive"`, and pick an effort level, which controls depth and cost.

```python
# Before
thinking={"type": "enabled", "budget_tokens": 10000}

# After, together with a chosen effort level
thinking={"type": "adaptive"}
```

Some behavior changes with this migration, so the edit is more than a rename. Rerunning last season's races through the updated Messages API request lets the developer compare results.